The incident.io connector for Claude lists three question tools: `ask`, `ask_incident` and `ask_telemetry`. Two further tools, `analysis_start` and `feedback`, are listed as well. On the connector's Claude marketplace page, these five appear in the same Tools list as the alert, catalog, escalation, follow-up and incident tools.